A content lead at a logistics firm wants a short list of what usually goes wrong when an AI applies company writing guidelines, so she can spot weak drafts quickly. Tribe AI's Brand Voice plugin for Claude Cowork has one. The "Voice Constant, Tone Flexes" reference file of its brand-voice-enforcement skill names four common enforcement mistakes:

1. Applying all voice attributes at maximum intensity.
2. Confusing voice with tone.
3. Rigid enforcement over natural flow.
4. Ignoring the audience.

The list rests on the file's core model. Voice is who the brand is (personality, values, identity) and never changes. Tone is how the brand speaks in a given moment, and it adapts to context. Reviewing a draft, she can ask whether it overloads attributes, alters the personality, reads mechanically or overlooks its reader.